Chartography, the Surge AI chart-reading benchmark used to evaluate the Claude Cookbook zoom tool, is a held-out evaluation set and must not be used for training. Its dataset card ships a canary string for exactly that purpose. The prompts, golden answers and metadata are © Surge AI under CC BY 4.0. Chart images sourced from the web remain the property of their original rights holders, and the cookbook redistributes nothing from the dataset.